**Decision guide: ask, add a prompt, or leave Claude Opus 5.6 alone?**

Some Claude Opus 5.6 behaviors need a system prompt change, some need a line in the request, and one needs nothing.

**You want to know how long work will take.** Just ask; no prompt changes are required. Claude Opus 5.6 can estimate the duration of its own work, for one task or for an entire roadmap. Treat the figures as rough. They usually assume that the model is the one doing the work, so state in the prompt when people will do it.

**You want richer visuals.** For artifacts, webpages, 3D scenes and similar tasks, Claude Opus 5.6 stays simple unless asked for more. Put this in the `user` message that requests the work:

```text
Make visuals look better.
```

Most visuals improved with it, illustrations and graphics above all. The price was roughly 15–40 percent more output tokens and considerably longer requests, so weigh polish against cost and wait.

**Your lists break apart.** When a bullet ends in a quote or a code block, Claude Opus 5.6 can leave that block without indentation, and the list splits. Anthropic's testing saw it most when the model wrote messages through a tool. If it shows up, this belongs in the system prompt, where it stopped the splitting in testing:

```text
When a quote or code block belongs to a bullet, indent it under that bullet so the list stays one list.
```

Placement differs between the two texts: the visual prompt travels with the individual request in a `user` message, and the indentation rule sits in the system prompt.